**Anything in Claude for Legal for checking citations? Or comparing a law across states?**

Yes to both, through two artifacts (interactive tools used and shared in Claude) in Anthropic's Claude for Legal gallery, introduced on October 28, 2026.

Cite check compares a legal document with its sources. It flags three kinds of problems: quotes that don't match, wrong page numbers, and sources that don't support the claim.

The Jurisdiction survey matrix handles cross-border comparison. It takes a legal topic, such as data breach notice rules, and compares it across states or countries in one table, with links to the underlying law.